# Worked example: serving Claude Opus 4.8 from one AWS account through the Claude apps gateway

A platform team runs the Claude apps gateway on Claude Code v2.1.281 or later and wants one model served only from account 222222222222. They edit two parts of `gateway.yaml`:

```yaml
upstreams:
  - name: bedrock-isolated
    provider: bedrock
    region: us-east-1
    auth: {}
    assume_role:
      role_arn: arn:aws:iam::222222222222:role/claude-gateway-bedrock
      # external_id: ${BEDROCK_ROLE_EXTERNAL_ID}

models:
  - id: restricted-claude-opus-4-8
    upstream_model:
      bedrock-isolated: us.anthropic.claude-opus-4-8
```

Here `auth: {}` stands for the gateway's own role, which only calls STS. The commented `external_id` line is enabled when the role's trust policy requires one.

The team grants the role in `role_arn` the Bedrock permissions this upstream needs, with `bedrock:CountTokens` included. Adding a `guardrail` block later would also require `bedrock:ApplyGuardrail`. The key accepts `arn:aws:iam::` and `arn:aws-us-gov:iam::` ARNs.

`restricted-claude-opus-4-8` is a custom id rather than a built-in model name, and its map holds only `bedrock-isolated`. For this id the gateway skips every other upstream, which means that the request, and the token count for an aborted request, can't fail over to a different account.

Two gaps remain. A request for a built-in model name can still arrive at `bedrock-isolated` and be signed with the same role, so when the team lists other upstreams they place this one last, as its account shouldn't serve those models. Also, the upstream has no `groups` list, so any developer the gateway admits can use it. To limit which models a developer can use, the team sets `availableModels` in a `managed` policy.